**Worked example: matching a deployment to Cerebrium Skills**

Suppose a developer has Python code for a real-time AI workload and wants to run it on serverless GPU with Cerebrium. The steps below check each part of that job against what the Claude marketplace listing says about the Cerebrium Skills plugin and the skill inside it, which is named "cerebrium."

1. **Checking the fit.** The listing says the plugin is for deploying and operating real-time AI workloads on serverless GPU and CPU, so this workload is within its stated purpose. A CPU version of the same job would be as well.
2. **Preparing cerebrium.toml.** Writing this file, or fixing an existing one, is among the tasks named for the cerebrium skill. The listing also claims verified guidance on cerebrium.toml.
3. **Picking hardware and a region.** The skill's description includes choosing hardware and regions, and hardware is a second subject on which the listing claims verified guidance.
4. **Deploying.** Sending Python code to serverless GPU or CPU is the first task that the skill's description names.
5. **Calling the result.** Once the code is deployed, the skill is meant to be used for calling endpoints such as REST, streaming and WebSocket ones. The plugin's summary names four endpoint types in all: REST, streaming, WebSocket and async.
6. **Handling scale.** Autoscaling is the third subject covered by the guidance that the listing calls verified.

A task outside these six steps can still fall within the skill's scope, because its description says to use it for any Cerebrium task.